**Q: Can I commit a list of protected credential files to our repo's `.claude/settings.json` so everyone on the team gets it?**

Partly. The Claude Code setting you want is `sandbox.credentials.files`, which shields credential files or directories from sandboxed commands. It is unset by default and holds an array of objects. Each object has a `path`, a `mode` of either `"deny"` or `"mask"`, and optional mask fields.

The key is allowed in any settings file, so a `deny` entry can be committed:

```json
{
  "sandbox": {
    "credentials": {
      "files": [{ "path": "~/.pgpass", "mode": "deny" }]
    }
  }
}
```

Masking is different. Claude Code drops `mask` entries found in the project's `.claude/settings.json` or in `.claude/settings.local.json`, so put those in user settings, managed settings, or the `--settings` flag.